"We don't have anyone called a Claude spend owner," says the operations manager of a 200-person architecture practice, scrolling the org chart for titles that match the rollout plan.

Searching by title won't work for a Claude Enterprise rollout. Titles differ too much between companies, and some of these roles may never have needed to exist. Claude Academy's deployment course advises looking at what the role requires: what the person is accountable for and what they can commit. For Spend, that is someone who can commit budget for the rollout, whatever the business card says.

The manager also doesn't need five separate people. Depending on company size and rollout strategy, one person may own several of the five decisions (Structure & Identity, Access, Governance, Spend, Visibility), or each may have a different owner.